Managing admins with nothing more than an API key may be possible in your Claude Console organization even if nobody on your team chose to allow it. To avoid breaking existing scripts when API keys lost sensitive actions by default on January 7, 2027, Anthropic enabled an exception for most organizations with recent key-based sensitive activity, such as member invitations. Have an admin look at the setting that lets API keys perform sensitive actions, since admin management comes with it.